**Heading order in the data-context-extractor sample SKILL.md?**

After the frontmatter and the title "ShopCo Data Analysis", the example `SKILL.md` generated by the `data-context-extractor` skill (in the `data` plugin of Anthropic's anthropics/knowledge-work-plugins repository) runs in this order:

1. SQL Dialect (Snowflake in the example)
2. Entity Disambiguation
3. Business Terminology
4. Standard Filters
5. Key Metrics
6. Knowledge Base Navigation
7. Common Query Patterns

The file therefore opens with Snowflake syntax notes and the meanings of "customer", moves through the glossary, default filters and metric definitions, points to the per-domain reference files, and ends with sample queries. ShopCo, the company it describes, is fictional.